**Briefing: What the Graphify Plugin for Claude Can Save or Change**

**Summary.** According to its Claude Marketplace listing, the Graphify plugin's tools do not edit source files. Using the plugin can still change other things, namely the repository's saved memory and the account's default workspace.

**Repository memory.** Besides exploring code, Graphify offers repository memory. A user can recall decisions and constraints that were saved earlier, or explicitly save a note for future work. The plugin's tool list includes `remember`, `recall` and `memories_about`.

**Conditions on memory.** Two conditions apply. A saved note may need workspace review before normal recall returns it, so a note that was just saved will not necessarily come back in the next recall. Memory features also depend on the user's workspace plan.

**A second route into memory.** Explicit notes are not the only entries that can be stored. If trail capture is enabled, some queries can save their query intent as repository memory too. The listing attaches this behavior to some queries, and only to the case where trail capture is turned on.

**The account default.** Selecting a workspace can change the user's account default. The tool list contains `set_workspace`, together with `list_workspaces` and `list_repositories`.

**At a glance.**

| Item | Effect of using the plugin |
|---|---|
| Source files | Not edited by the tools |
| Explicit notes | Saved to repository memory; may require workspace review before normal recall |
| Query intent | Can be saved by some queries when trail capture is enabled |
| Account default | Can change through workspace selection |